The request lifecycle of the Anthropic API, the path from client to server to API to Claude and back, is useful to developers in four ways. Understanding it helps them design secure architectures that protect API keys, set token limits appropriate to their use case, handle different stop reasons (the response's explanation of why generation ended) in application logic, and debug issues by knowing where in the pipeline they might occur.